**Briefing: Read-only GitHub access in Claude Tag (December 7, 2026)**

*What was announced.* Anthropic's changelog entry of December 7, 2026 announced that Claude Tag supports read-only access to GitHub repositories. Claude Tag is used in Slack, where people put questions to Claude. With the new option, an admin can let those people ask Claude about a repository without letting Claude change it.

*What read-only allows.* Claude can answer questions about how the code in the repository works. Anthropic's example is a support or sales channel, whose members can ask Claude to explain the code.

*What read-only withholds.* Under this level of access, Claude can't push changes to the repository, and it can't open pull requests, which are proposed code changes submitted to a repository for review. The limit comes with a condition: it holds unless another grant allows those actions. A read-only setting therefore does not by itself guarantee that Claude is unable to change a repository, because a separate grant may still permit pushes or pull requests.

*Who can use it.* Team and Enterprise plans include the feature. Admins are the ones who set it up, and the changelog files the entry under Slack as the surface and "IT and admins" as the department. The people asking questions in a Slack channel rely on the access that an admin has chosen for the repository.